Autocomplete shows an event-planning platform's Java developer more than one dated class for letting Claude run code, and the names differ only in their digits. The product has two jobs: one produces a file through a skill, and the other lets Claude's code call the platform's venue-pricing tool.

The Anthropic Java SDK pairs each of these features with its own code execution tool class. Both are non-beta and go through `client.messages()`.

| Feature | Code execution class | Companion types |
|---|---|---|
| Agent Skills | `CodeExecutionTool20260521` | `ContainerParams`, `SkillParams` |
| Programmatic tool calling | `CodeExecutionTool20260120` | `Tool`, `ContentBlockParam` |

The file-producing job uses Agent Skills, so it takes `CodeExecutionTool20260521`, and its output is downloaded with `client.files().download(fileId)`. The pricing job is programmatic tool calling, so it takes `CodeExecutionTool20260120`, and the pricing tool gets `.addAllowedCaller(Tool.AllowedCaller.CODE_EXECUTION_20260120)`.